A piano manufacturer's developer read about a beta for Claude Platform on AWS and assumed that any customer could switch it on for a tool like her internal warranty-letter drafter. When she opens the sign-up portal, she sees a button for submitting an application and no terms to agree to.

Only eligible organizations can get Enterprise Frontier Safeguards (EFS), which is in beta. When the **Enterprise Frontier Safeguards** card in the Verification Portal (https://portal.anthropic.com) shows **Apply**, the organization has to apply for EFS first, because accepting the terms comes after Anthropic's approval.

A different case needs less work. If the Anthropic account team has already given an organization access, that organization can skip accepting the terms. Access doesn't turn EFS on for any workspace, so the next steps are adding a storage bucket and turning EFS on for a new workspace.